# The life of one streamed turn on a message thread

Message threads are in beta on the Claude API, Claude Platform on AWS, Claude Models on Google Cloud (Anthropic managed) and Microsoft Foundry. A thread holds the conversation server-side, and an SDK helper object manages its requests. A streamed turn passes through four moments.

**Start.** The call is `thread.stream(...)` in Python, TypeScript and Ruby, `thread.SendStreaming(...)` in C#, `thread.SendStreaming(ctx, params)` in Go, `thread.sendStreaming(...)` in Java and `$thread->sendStream(...)` in PHP. C# delays the request until the code begins reading the stream.

**Record.** The helper records the response when the `message_stop` event arrives, which is why the stream should be read to its end.

**Early exit.** Code that quits reading sooner must end the stream to free the thread for the next turn.

**Result.** The finished response comes from the stream object in three SDKs and from the helper in four.

| SDK | End the stream early | Finished response |
| --- | --- | --- |
| Python | Leave the `with` block | `stream.get_final_message()` |
| TypeScript | Leave the loop or call `abort()` | `stream.finalMessage()` |
| Ruby | `close()` | `stream.accumulated_message` |
| C# | Dispose of the enumerator (leaving `await foreach` does it) | `thread.LastMessage` |
| Go | `Close` | `thread.LastMessage()` |
| Java | `close()` | `thread.lastMessage()` |
| PHP | `close()` | `$thread->lastMessage()` |

The four helper-based accessors have a trap. When a turn ends in a refusal (`stop_reason: "refusal"`), they keep returning the response of the turn before it, or nothing if the refused turn was the first. C#, Go, Java and PHP code therefore detects a refusal by watching the stream's events.